**`sandbox.allowNestedUserNamespaces` in Claude Code**

`sandbox.allowNestedUserNamespaces` is the Claude Code setting to look at when a sandboxed command on Linux or WSL2 fails with `unshare: unshare failed: Operation not permitted`. A sandboxed command is a shell command that Claude runs with Bash sandboxing on, and programs that create user namespaces can fail inside one. The setting carries a security cost: it can let code escape the sandbox.